Whether last turn's reasoning costs anything in the next Claude API request comes down to one question: does the model keep it or strip it? On Claude Sonnet 4.6, which keeps thinking from earlier turns by default, the reasoning fills part of the context window and is charged as input. On Claude Haiku 4.5, which strips it by default, it uses no window space and carries no charge. In both cases, thinking from earlier turns stays outside the `max_tokens` count.